**Code review: a refusal cost estimator for the Claude API (Python)**

The submitted function estimates the USD cost when Claude Opus 5.5 declines a request before any output and Claude Opus 4.8 answers a hand-written retry.

```python
def estimate(input_tokens, retry_output_tokens):
    refusal = input_tokens * 4 / 1_000_000
    retry_in = input_tokens * 5 / 1_000_000
    retry_out = retry_output_tokens * 25 / 1_000_000
    return refusal + retry_in + retry_out

estimate(20_000, 1_000)  # $0.205
```

**Comment 1: the refusal is always charged.** The arithmetic is right for a billed refusal on uncached input, given equal input counts on both models: $0.08 at $4 per million, plus $0.10 and $0.025 for the retry at $5 and $25 per million. An unbilled refusal should total $0.125. Token counts in `usage` can't settle this because they are reported either way. Pass in `stop_details.category` and whether output was produced, then zero the refusal line when it is unbilled.

**Comment 2: caching is ignored.** Each prompt cache is tied to one model, so for cached conversations the retry writes to the Claude Opus 4.8 cache. Fallback credit bills the already cached part at the read price instead. The estimator needs a branch for that.

**Comment 3: confirm the credit is redeemed.** Since we write this retry ourselves, it has to include the token from the refusal. Only server-side and client-side fallback apply the credit without that step. Apply the read price in the estimate once the retry sends the token.